**Three mitigations for step 2 of breakdown-to-next-report**

Step 2 of the breakdown-to-next-report skill, in the Claude for Manufacturing plugin, is where the evidence about a breakdown is read. Without a live CMMS (computerized maintenance management system) connector, any one of three mitigations satisfies it. The technician can trigger an on-demand export, work orders for that asset can be pasted or uploaded, or the technician can simply describe recent work in conversation. The skill calls all three cheap and says to build the chain so any one of them is enough.